The `allowed_hosts` list of a Google service account credential in a Claude Tag Bundle (type `gcp_service_account_key`) names the Google API hosts that Claude calls. A credential meant for Cloud Storage, for example, sets it to `["storage.googleapis.com"]`. Google's token host, where the access token comes from, doesn't need an entry. The field is spelled `allowedHosts` in the Java and PHP SDKs and `AllowedHosts` in the C# and Go SDKs. It belongs to the Claude Tag API, a beta that only Claude Enterprise organizations can use.